Retrieval Augmented Generation (RAG) adds complexity that the developer has to manage. It requires a preprocessing step that splits documents into chunks, the smaller pieces later sent to Claude. It also needs a search mechanism that finds which chunks are relevant to a given question. Both parts are extra work compared with placing a full document in one prompt to Claude.